# Troubleshooting network limits in Claude Managed Agents cloud environments

These entries concern cloud environments with `limited` networking on Claude Managed Agents (beta), where `allowed_hosts` is the list of hosts that the environment permits.

**Session creation is rejected for an agent that declares an MCP server.**
While `allow_mcp_servers` is off, its default, a check runs as the session is created and refuses the request when any MCP server's host is absent from `allowed_hosts`. Leave the setting off and add the host, provided that you operate or trust the server. Listing it also lets code in the sandbox reach that host.

**The session started, but an update to it is rejected.**
Look at whether the update changes `mcp_servers` (Java, PHP: `mcpServers`; C#: `McpServers`; Go: `MCPServers`). Such an update triggers the same host check as creation.

**Turning on `allow_package_managers` or `allow_mcp_servers` did not let `web_fetch` read a site.**
Web search and web fetch gain no hosts from either switch. A help center that the agent reads with `web_fetch`, for example, is allowed by naming its host in `allowed_hosts`.

**A host was removed, yet an agent still reaches it.**
Check when the session began. One that was already running at the time of the change can continue under the previous limits until it ends. Stop it and start a fresh session.

**An attached GitHub repository is readable although `github.com` is not listed.**
This is expected. Attached repositories, files and memory stores remain available independent of `allowed_hosts`.